**How small a gap is too small to trust?**

A few cents of mean cost, or one or two tasks of pass rate, may be all that separates `medium` from `high` after one pass through a sample on the Claude API. Gaps of that size are noise when every effort setting has been run a single time, so neither level has been shown to be better. The remedy is repeat trials at the contending settings, offered with their cost stated.